An audio engineer wants colleagues to let Claude control the editing program on their laptops, but none of them have Node or Python installed. The `build-mcp-server` skill from the mcp-server-dev plugin points to MCPB: a local MCP (Model Context Protocol) server packaged together with its runtime, so users don't need Node or Python. The skill describes MCPB as the sanctioned way to ship local servers. It tells Claude to choose it when the server must run on the user's machine, which it spells out as reading local files, driving a desktop app, talking to localhost services, or needing OS-level access. Driving a desktop editor fits the second case. Once that is settled, Claude is told to hand off to the `build-mcpb` skill, which handles the packaging.